Blocked from direct access to a product-feedback hub during a search for feature requests at Anthropic, Claude found hub items by way of cross-references in Slack. The search itself used about 20 variants, spread over several Slack channels and the workspace at large, and a first-pass list posted by another internal assistant was merged in with duplicates removed. Anthropic's August 2026 article reports this as work done for Steph Soderborg by Claude Tag.